A technical writer named Hana tested her style-checking Agent Skill and got a nicely edited paragraph back. She assumed the skill had worked, then wondered whether the agent had simply edited the text on its own.

The final answer does not settle the question. In trigger testing for Agent Skills, a skill counts as triggered when the agent loaded its `SKILL.md` file, and as not triggered when the agent went ahead without consulting it.

To see which happened, Hana looks at her agent client's observability features. Most clients expose something that shows which skills were consulted during a run: execution logs, tool call histories, or verbose output. Her client's own documentation tells her which of these it offers. If the record shows `SKILL.md` being loaded, she marks the run as a trigger; otherwise she marks it as a miss.